The 8D, a report organized into eight disciplines from D1 Team to D8 Close and recognize, is contractually required by many customers, especially in automotive and aerospace, according to the reference for the root-cause-capa skill in Anthropic's Claude for Manufacturing plugin. That reference says this is precisely why the 8D makes a good drafting target, and gives the reason in a few words: "it is a fixed shape."